**Anthropic's stated next steps on cyber defense, August 2026**

Anthropic's announcement of August 21, 2026, titled "Bringing the cybersecurity capabilities of Claude Mythos 5 to more defenders," ended with a commitment about future collaboration. The company said it would continue to work with government partners, organizations, open-source maintainers and the broader industry. The stated purpose was to build the resilient cyber infrastructure that, in Anthropic's view, today's highly capable AI models demand.